Riverside's listing in the Claude marketplace describes what Claude can do once it is connected to the Riverside video and podcast platform. According to the listing, Claude can find any moment across the user's episodes, cut clips, make edits and clean up the audio. It can also add captions and branding, draft show notes and social posts, and publish to the user's channels. These tasks follow from Claude reading the user's transcripts and understanding their recordings.